**Q: I want to give Claude access to outside data in my Bedrock app, but I'm staring at an empty file. What do I write first?**

Start with the tool function, the code your server runs to fetch the external data. As taught in the Claude Academy course on Claude with Amazon Bedrock, developers implementing tool use often need to:

- Write the tool function first.
- Create a JSON schema specification.
- Handle the ToolUse and ToolResult parts, which correspond to Claude's request for data and the data your server returns.
- Include the schema with the request to Claude.

Expect this build order to differ from what happens at runtime, where the sequence is JSON schema, ToolUse part, tool function, ToolResult part.